**Q: Months ago I set `ANTHROPIC_GOOGLE_CLOUD_BASE_URL` for an experiment and forgot about it. Does it matter for `ant` today?**

Yes, so unset it. When the `ant` CLI runs against Claude Models on Google Cloud (Anthropic managed), that variable replaces the request URL, as does the flag `--google-cloud-base-url`. Whatever address it holds receives your Google token.

```bash
unset ANTHROPIC_GOOGLE_CLOUD_BASE_URL
```

The similarly named `ANTHROPIC_BASE_URL` and `--base-url` behave differently: `ant` doesn't use them on this platform, so they can't redirect it. If you ever do need another URL on purpose, the two Google Cloud forms are the ones that take effect. All of this assumes a current `ant` (1.43.0 or later); builds before 1.39.0 ignore the Google Cloud settings.